Sign in with Claude gives Claude users one less login to manage, according to Anthropic's December 16, 2026 beta announcement. The benefit applies in two situations: when a user is signing up for a new app, and when a user is connecting a plugin. Plugins connect Claude to apps and tools, and the feature lets users reach supported ones with their Claude account.